After interviewing a bookkeeper, one colleague at a hardware store writes "pretty good" and another writes "7 out of 10." The manager can't compare the two. The scoring rubric in the job-post-builder skill of Anthropic's small-business plugin puts every interviewer on one 1–5 scale for each competency:

| Score | Label | What it means |
|---|---|---|
| 5 | Exceptional | Exceeds bar; would be a top 10% hire for this competency |
| 4 | Strong | Clearly meets bar; evidence is specific and compelling |
| 3 | Meets bar | Adequate evidence; some gaps but nothing disqualifying |
| 2 | Below bar | Gaps are significant; would need close management in this area |
| 1 | Does not meet bar | Clear deficiency; would be a blocker for this role |

On this scale a 3 already meets the bar, and a 1 marks a deficiency that would block the hire for the role.